**What should the system prompt say about output files when we run our own sandbox?**

*We're setting up Claude Managed Agents with a self-hosted environment, and I'm drafting the agent's instructions.*

Name an output directory yourself. Pick a directory under the agent's working directory and write its full path into the system prompt, so the agent knows exactly where deliverables belong.

This step is needed because a self-hosted sandbox (an environment with `config: {type: "self_hosted"}`, where `bash`, file operations and code run in a container you control) has no `/mnt/session/outputs/`. Don't copy that path over from a prompt written for a cloud environment. The self-hosted worker, the outbound-polling process that connects your container to Anthropic's agent loop, doesn't upload deliverables either. Collecting the files from the directory you named is up to your own code.